**Q: I send a prompt in the Claude Code panel in VS Code and nothing comes back. There's no reply and nothing useful to go on. How do I find out what's wrong?**

Try Claude Code outside the editor, where a more detailed error may appear. Install the standalone Claude Code CLI, the command-line version that runs in a terminal, and start it:

```bash
claude
```

Look at the terminal for a more specific error than the Claude Code VS Code extension gave you. After that check, report the problem. The order for an unresponsive Claude in the extension is to install the CLI, run `claude` to look for the error, and then file the report.